**New to Claude Tag here. If I remove the domain entry for `status.example.com` from our Bundle, is Claude cut off from that host?**

Not necessarily. A domain entry is one rule, in a Claude Tag Bundle, that allows or blocks Claude's network requests to named hosts. Once you delete it with the Claude Tag API (beta, Claude Enterprise organizations only), three things decide whether Claude can reach `status.example.com`: the entries that remain, any credentials that match the request, and the environment, which is the sandbox that Claude works in. Another allow entry or a matching credential could still let the request through. If nothing matches, the environment's network access setting applies. When the goal is to refuse requests, add a block entry.